A mock-interview trainer wants shorter histories. Its developer picks the "important" questions and answers to be summarized, skips the small talk near the end of that stretch, and plans to keep the newest turns verbatim.

Hand-picking leaves a gap, and on-demand compaction on the Claude API (beta `compact-2026-09-04`, `"compaction": {"type": "summarize"}`) requires that the kept turns directly follow the summarized messages. That requirement is the reason the compaction request carries exactly the `messages` of a request that was already sent.

The trainer should save the `messages` from an earlier request and submit them unchanged with the `compaction` field. When the signed `compaction` block arrives, it drops exactly those messages from the front of the history and puts the block first, as an `assistant` message of its own. Everything appended since then stays, thinking included, and keeps verifying.